The `skills` array is a top-level field of an agent in Claude Managed Agents (beta) and lists up to 500 skills. Each entry's `type` tells the two kinds apart. `"anthropic"` marks an Anthropic skill, identified by a `skill_id` such as `xlsx`. `"custom"` marks a custom skill, with an ID like `skill_abc123`; the example below also gives its `version` as the string `"1"`.

```json
{
  "skills": [
    { "type": "anthropic", "skill_id": "xlsx" },
    { "type": "custom", "skill_id": "skill_abc123", "version": "1" }
  ]
}
```